Anthropic's support team and its Discord community are the two contacts offered for questions about Claude. The support team is reached at https://support.claude.com/, and the Discord community is found at https://www.anthropic.com/discord. Either one is an option for someone getting started with Claude, whether that person is a developer integrating Claude into an application or a user trying it firsthand.